Webinar registration with rate limits is shown in an official Zoom REST API sample named `sample-registration-app`. A showcase of the unified build flow is published as `task-manager-sample`. For WebSockets, Zoom has two repositories: pairing WebSocket with Redis is covered by `websocket-redis-example`, and a connection demo is provided by `websocket-js-sample`. These descriptions come from the sample list kept by the Zoom plugin in Anthropic's knowledge-work-plugins repository.